# Listing sessions in Managed Agents (beta)

The Claude API's Managed Agents beta exposes its sessions through the List Sessions endpoint, `GET /v1/sessions`. The endpoint returns a paginated list, and every query parameter that narrows the list is optional. The simplest request against the Claude API host therefore has no query string:

```bash
curl https://api.anthropic.com/v1/sessions \
    -H 'anthropic-version: 2026-10-21' \
    -H 'anthropic-beta: managed-agents-2026-04-01' \
    -H "Authorization: Bearer $ANTHROPIC_API_KEY"
```

## Headers

Three optional headers are defined for the endpoint. `anthropic-version` is a string. `anthropic-beta` is an array of beta names, and the call above passes `managed-agents-2026-04-01`. The third, `anthropic-workspace-id`, is a string that this basic call does not send.

## The response envelope

A successful response has three top-level fields:

- `data` is an array of `BetaManagedAgentsSession` objects.
- `next_page` is an opaque cursor, meaning a string that is passed back unchanged. It is null when no more results remain.
- `prev_page` is the opaque cursor for the preceding page. It is null on the first page.

## Inside a session object

The session in the endpoint's sample response has an `id` such as `sesn_011CZkZAtmR3yMPDzynEDxu7` and `type: "session"`. Its other fields fall into loose groups. `title`, `status` and `metadata` describe it. `agent`, `environment_id`, `deployment_id`, `resources` and `vault_ids` hold the objects and IDs connected to it. It also carries `budget`, `async_tools`, `outcome_evaluations`, `stats` and `usage`. The timestamps are `created_at`, `updated_at` and `archived_at`; in the sample, `archived_at` is null and `status` is `idle`.